# Deciding which credential a Vercel Sandbox should hold

This guide covers the Vercel demo in Anthropic's claude-quickstarts repository (`managed-agents/self-hosted-sandboxes/vercel/`), where a webhook-triggered Vercel Function starts one Vercel Sandbox per managed-agent session. Two credentials are in play: the environment key, which belongs to the whole self-hosted environment, and the per-session `secret` attached to a work item.

**Start from what the agent can see.** The agent in the Sandbox runs arbitrary bash, so anything stored in the Sandbox is readable by the agent. For that reason the demo keeps the environment key in the function.

**If the work item carries a secret, keep the default.** The function passes the Sandbox that `secret` and nothing else. The sessions token inside it is scoped to one session, which means a leaked token cannot be used to claim work belonging to another session.

**If the work item has no secret, expect a refusal.** Not every environment issues per-session secrets. When an item arrives without one, the function force-stops it and writes `REFUSED` to its log.

**If you need such items to run, ask one question: does every session in this environment trust every other?**

- When the answer is no, leave the refusal in place.
- When the answer is yes, you can override it. Use `vercel env add` to set `ALLOW_ENVIRONMENT_KEY_IN_SANDBOX=true`, and the item runs with the environment key inside the Sandbox.

The override places the environment key where the agent's bash commands can read it, which is the exposure the default avoids. Mutual trust among all sessions in the environment is the only condition under which the demo's README says to set it.